**Our Claude app's transcripts are sitting in Datadog. Any reason not to export a sample for an eval right now?**

You have the best raw material: production transcripts or logs are the highest-fidelity source of eval inputs, whether they live in Datadog, a database, S3 or a logging endpoint. Before pulling anything, confirm that the data is usable in practice, which is a higher bar than being available today.

Ask two questions. Is there a retention policy that will force you to delete this data? Does it contain PII (personally identifiable information) that can't sit in a repo? If either answer is yes, you can store only identifiers and fetch inputs at eval time, have the data owner anonymize a sample, or rewrite the inputs as synthetic equivalents.